An intake form at a newsroom research service asks each new publisher for "bucket name" and "key name". The publisher holds its own storage, and those two answers turn out to be too little to finish the setup on Amazon Bedrock.

Enterprise Frontier Safeguards (EFS) keeps retained Claude prompts and responses in storage that the customer controls. The platform saves that storage on the end customer's Bedrock project with `aws bedrock put-project-data-retention-storage`, whose `--storage-configuration` value has three parts:

```text
kmsKeyArn=arn:aws:kms:us-east-1:111122223333:key/1234abcd-12ab-34cd-56ef-1234567890ab,s3BucketArn=arn:aws:s3:::amzn-s3-demo-bucket,s3BucketOwner=111122223333
```

`kmsKeyArn` takes the ARN of the KMS key. `s3BucketArn` takes the bucket's ARN, in the form `arn:aws:s3:::amzn-s3-demo-bucket`. `s3BucketOwner` takes the ID of the AWS account that owns the bucket, which here is the publisher's account. The form should collect two ARNs and one account ID.